**RedactMemoryVersion (Claude Managed Agents)**

RedactMemoryVersion acts on one memory version, the snapshot that Claude Managed Agents (beta) records for a mutation in a memory store. It clears four fields: `content`, `content_sha256`, `content_size_bytes` and `path`. The actor and the timestamps are preserved.

```
POST /v1/memory_stores/{memory_store_id}/memory_versions/{version_id}/redact
```

The method is `POST`, and the action is the `/redact` suffix on the version's path.